**Q: The Zoom Plugin has two skills with "plan" in the name. How do they differ?**

They answer different questions. In the Zoom Plugin, located in partner-built/zoom-plugin of the anthropics/knowledge-work-plugins repository, `skills/plan-zoom-product/SKILL.md` picks the right Zoom developer product. Its output is a choice about what to build on. The second one, `skills/plan-zoom-integration/SKILL.md`, turns an idea into an implementation plan, so it concerns how the work gets carried out. A developer who is unsure which Zoom product fits a use case wants `plan-zoom-product`, while one who has an idea and needs a plan for implementing it wants `plan-zoom-integration`. Both are listed among the plugin's primary entry skills.